**Keeping the prompt cache when effort changes mid-session**

Raising or lowering effort partway through a Claude Code session on Claude Fable 5.1 used to invalidate the prompt cache. Version 2.1.260 of Claude Code, released September 3, 2026, stopped that from happening on this model, whose ID is `claude-fable-5-1`. The command that received the improvement was `/effort`.